**The Capabilities guides of the Claude Cookbooks**

The `capabilities` directory of Anthropic's GitHub repository anthropics/claude-cookbooks is headed "Claude Capabilities". Its README describes it as a collection of guides that showcase specific capabilities where Claude excels. Each guide takes one capability and explores it in depth. It discusses potential use cases, prompt engineering techniques for optimizing results, and approaches for evaluating Claude's performance on that kind of task.